**Q: How does the pre-meeting subagent find a household in MoneyGuide, and what happens on a bad match?**

It searches by surname. According to the `/pre-meeting` skill in Anthropic's Claude for Financial Advisors plugin, MoneyGuide stores households surname first and its search matches the start of the name. Identity is resolved inside that pull, and two failure results are defined. When several households match, or the only match is a different household, the subagent returns `IDENTITY MISMATCH` together with what it saw. When nothing matches at all, it returns `NOTHING FOUND` and names the surname it searched.